Windsor.ai for Organic Traffic, a Claude marketplace plugin, comes with six skills. They are `google-analytics-4`, `google-business-profile`, `google-search-console`, `organic-traffic-get-started`, `organic-traffic-insights` and `seo-tools`. The first three are each named after a Google product. Of the others, one handles setup, one handles reporting across several data sources, and one reads SEO tool and webmaster data.